Authors of Claude Code skills sometimes need the text of SKILL.md to refer to the directory that holds the skill itself. Claude Code 2.1.69, released on March 5, 2026, supplied a variable for that purpose, to be used in SKILL.md content wherever the skill's own directory was meant. Its name was `${CLAUDE_SKILL_DIR}`.